# Porting guide: updating a Claude Code mod for 2.1.299

A mod extends Claude Code through hooks such as `turn.start` and draws interface elements with `Text` and `Box`. Version 2.1.299, dated October 14, 2026, changed several things that a mod author should revisit.

1. **Replace `bold`.** `Text` gained `size`, `weight`, `mono` and `tabular`, and `bold` was deprecated in favor of `weight`. `Box` gained named spacing steps that run from `xs` to `xl`.

2. **Recheck `turn.start` handlers.** The hook used to hear only the main loop's turns. It began hearing the turns of subagents and teammates too. `e.agentId` tells them apart: it is absent on the main loop, so a handler meant for the main loop should skip events that carry it.

3. **Use the richer hook inputs.** The `skill.prompt` hook started receiving the skill's frontmatter, source, plugin name and file path. The `session.append` hook gained a `queue` door, through which a mod can make the transcript's queue records differ from the prompt as sent.

4. **Update exact-tree assertions.** In `claude plugin test`, the Box or Text root that each mod contributes to a `ui.render` tree began carrying `part: { plugin }`, which names the mod. An assertion that compares the exact tree must include it.

5. **Answer served methods in time.** `claude plugin test` started failing a call to a mod's served `$` method that had not answered within ten seconds, matching what a session does.

6. **Watch nesting depth.** Plugin hooks and workflow scripts began refusing handed-back values nested deeper than 28,000 levels, with an error that names the limit. Workflow scripts had allowed 100,000 levels.